**How much should I budget for a Claude Tag pilot? Is there a cost-per-task figure I can multiply out?**

No per-task cost guidance is published for Claude Tag. Set a spend limit (the monthly cap on Claude Tag's use of your organization's usage balance) that you're comfortable with for the first month. Then watch the per-channel usage breakdown at `claude.ai/admin-settings/usage/claude-tag` and adjust.

Promotional credits change where to look. If a promotional credit covers the pilot's usage, that breakdown shows $0.00. In that case, watch the **List price** column of the **Spend by channel** table at `claude.ai/analytics/claude-tag` instead.